**What has to be in place before `AddTools()` works on my Go tool runner?**

Three prerequisites apply to adding or removing tools on a running tool runner, which is itself a beta feature of Anthropic's SDKs:

1. The model supports mid-conversation system messages and tool changes.
2. The runner was created with the `inline-tools-2026-09-15` beta.
3. The platform you call accepts that beta.

The same conditions cover `RemoveTools()`. Go and C# share those two names. In Python the helpers are `add_tools()` and `remove_tools()`, TypeScript and PHP use `addTools()` and `removeTools()`, and Java uses the singular forms `addTool()` and `removeTool()`. Because the beta is set when the runner is created, decide up front whether the run will need tool changes.